**Q: How do I see which Claude models Bedrock offers in my AWS region?**

Use the AWS CLI command `aws bedrock list-foundation-models`. The evaluation in the Claude Cookbook's Retrieval Augmented Generation (RAG) guide, published July 2, 2024, describes it with three additions: `--region` to choose the region, `--by-provider anthropic` to list Anthropic's models, and a query parameter that returns the model IDs.

With `us-west-2` as the example region, the command with the first two options is:

```
aws bedrock list-foundation-models --region us-west-2 --by-provider anthropic
```

Replace `us-west-2` with the region you work in, and add the query parameter to get the model IDs. Bedrock access depends on a configured AWS CLI, which is a separate setup from the Anthropic account and API key that the direct API uses.